Zoom's Video SDK, as described by the Video SDK runbook in the partner-built Zoom plugin of Anthropic's `knowledge-work-plugins` repository, is for custom video experiences: video sessions that the developer designs. It is not for the Zoom Meeting UI. The runbook sends two kinds of builder to the Meeting SDK instead: those who expect native Zoom meeting UI behavior, and those who want to embed a Zoom-native meeting experience.